Each of the seven IAM roles for a customer-held Amazon S3 bucket under Enterprise Frontier Safeguards (EFS) on Claude Platform has its ARN reported among the CloudFormation stack's outputs. The ingest, read and maintenance roles appear as `IngestRoleArn`, `ReadRoleArn` and `MaintenanceRoleArn`. The media-erasure, verifier, transcripts and review roles appear as `MediaErasureRoleArn`, `VerifyRoleArn`, `TranscriptsRoleArn` and `ReviewRoleArn`. The KMS key encrypting the bucket is in `KeyArn`, the region shared by bucket and key is in `BucketRegion`, and the bucket itself is in `BucketName`. The file's version, `"2"`, is output as `TemplateVersion`.